The increase request endpoints of the Spend Limits API let a Claude Enterprise admin review and resolve members' requests for a higher spend limit. Two of them read, supplying the context needed to decide, and two of them act on a single request:

```
GET  /v1/organizations/spend_limit_increase_requests
GET  /v1/organizations/spend_limit_increase_requests/{id}
POST /v1/organizations/spend_limit_increase_requests/{id}/approve
POST /v1/organizations/spend_limit_increase_requests/{id}/deny
```

The first call lists requests, the second fetches one by its ID, and the last two approve or deny it.